A 400 response opening with `Requests sent from a sandbox with restricted network access are not allowed to validate a credential.` points to one kind of Claude API call. Code in a `limited` Claude Managed Agents sandbox tried to validate a vault credential of type `mcp_oauth`. Making the request from outside the sandbox fixes it, while adding hostnames to `allowed_hosts` does not. The Managed Agents beta header is `managed-agents-2026-04-01`.